**Baseline is close to the ceiling and the interval is wide. Worth climbing?**

*We've got a Claude-based classifier with roughly 3 points left before the ceiling, and our paired-difference interval is about ±5. I was planning to run five rounds and see what happens.*

Hold off, because those rounds could not demonstrate a real in-scope win however good your changes were. Your noise floor (the paired-difference confidence-interval half-width, 5 points) exceeds your headroom (ceiling minus baseline, 3 points). In the `/claude-api hillclimb` workflow the same verdict applies when the noise floor is bigger than the smallest improvement you would act on; exceeding either one is enough. Fix the measurement before the loop starts, not after several rounds: add reps, add cases, or switch to a finer-grained metric.